A test request comes before your own code, and reading up on Google Cloud's rate limits comes before any production traffic, in the final stage of leaving Claude Models on Google Cloud (Anthropic managed). Earlier stages prepare for that moment. The opening step verifies access requirements for both the project and the calling identity, and a later step makes sure nothing your code relies on is among the unsupported features. These checks belong to the migration to Claude Models on Google Cloud (Google managed).